Once a user's Zoom token has been revoked, the app should clear out what it stored and send the user back to re-authorize. The partner-built Zoom plugin's OAuth token lifecycle guide does this in three steps: detect the revocation with `error.code === 4741`, remove the user's tokens with `await deleteUserTokens(userId)`, and redirect with `res.redirect('/auth')` in its example. Error 4741 is "Token has been revoked", and the guide calls the practice "Handle Revocation Gracefully".